**Q: Removing an old telemetry destination with the Anthropic Go SDK: does the delete call return just an error?**

It returns a value as well as an error. `client.Beta.Organization.TelemetryDestinations.Delete` is a beta method in anthropic-sdk-go that removes a telemetry destination from the organization. It sends DELETE /v1/organizations/telemetry_destinations/{destination_id} and gives back `*anthropic.BetaDeletedTelemetryDestination` and an `error`.

```go
var body anthropic.BetaOrganizationTelemetryDestinationDeleteParams
deleted, err := client.Beta.Organization.TelemetryDestinations.Delete(ctx, destinationID, body)
```

The method has three arguments: a `context.Context`, the `destinationID` string that fills the `destination_id` path parameter, and an `anthropic.BetaOrganizationTelemetryDestinationDeleteParams` value. The result type differs from the `*anthropic.BetaTelemetryDestination` that `New`, `Get` and `Update` return, so assign it to a variable of its own.